**Q: What will the finished entry look like when Claude uses the journal-entry skill from Anthropic's finance plugin?**

The skill (anthropics/knowledge-work-plugins) tells Claude to use a standard format. A header gives the type, period, preparer and period end date, followed by a table with a total row, the supporting detail and a reversal line:

```
Journal Entry: [Type] — [Period]
Prepared by: [User]
Date: [Period end date]

| Line | Account Code | Account Name | Debit | Credit | Department | Memo |
|---|---|---|---|---|---|---|
| 1 | XXXX | [Name] | X,XXX | | [Dept] | [Detail] |
| 2 | XXXX | [Name] | | X,XXX | [Dept] | [Detail] |
| | | **Total** | X,XXX | X,XXX | | |

Supporting Detail:
- [Calculation basis and assumptions]
- [Reference to supporting schedule or documentation]

Reversal: [Yes/No — if yes, specify reversal date]
```

An entry that reverses must state its reversal date on the last line.